**Getting a marketplace's plugin changes without running update commands**

A Claude Code user who wants a team's plugin marketplace to refresh unattended can arrange that personally, with no admin involved. The owner of the marketplace can't do it for them, since `marketplace.json` offers no field for the purpose. Three steps are needed: open `/plugin` in a Claude Code session and go to **Marketplaces**, pick the marketplace in question, and switch on auto-update. What this enables is background auto-update, which refreshes the marketplace and installed plugins after a session starts.